**`rbac_group_id` in Get Connector Usage rows**

`rbac_group_id` is the tagged identifier of an RBAC (role-based access control) group, in the form `rbac_group_...`. Its spelling matches the one used by the spend-limits API. In the beta Get Connector Usage endpoint of the Claude API, available on a Claude Enterprise plan with a `read:analytics` key, this optional string-or-null field is present only when the request grouped by it:

```
GET /v1/organizations/analytics/connectors?group_by[]=rbac_group_id
```